**How are the Zoom Cobrowse SDK error codes organized? I see numbers like 1006 and 2001 and can't tell what kind of problem each one is.**

The zoom-cobrowse-sdk skill, part of the partner-built Zoom plugin in the anthropics/knowledge-work-plugins GitHub repository, sorts the codes into four categories. Session errors are 1001, 1002, 1004, 1011, 1012, 1013, 1015, 1016 and 1017. PIN errors are 1006, 1008, 1009 and 1010. The auth category contains one code, 2001, and the service category also contains one, 9999. So 1006 is a PIN problem and 2001 is an authentication problem. Because the PIN codes are numbered in among the session codes, a number in the 1000s does not identify its category by range alone.